**Q: I'm new to this and scoping a rollout of Claude for Intune. Which plan, licenses and iOS version do we need to have lined up?**

Check these four basics for Claude for Intune, the managed version of Claude for iOS:

- **Plan:** your organization is on the Claude Enterprise plan.
- **Intune:** the organization uses Microsoft Intune, and you can get into the Microsoft Intune admin center.
- **Operating system:** devices run iOS or iPadOS 18.0 or later.
- **Licenses:** every employee who will use the app holds a Microsoft Intune license.

Setup work comes on top of that list. Anthropic must enable Microsoft sign-in for your email domains, a Microsoft Entra admin must grant admin consent, and an app-protection policy covering the app must be assigned to all its users.